Three tiers govern alert timing in the template used by `/regulatory-legal:cold-start-interview`, from Anthropic's claude-for-legal repository. An immediate alert goes out for "Always material" items: final rules from specified regulators, enforcement in the user's sector, and anything mentioning the company. The weekly digest collects "Review-worthy" ones: proposed rules from watched regulators, related enforcement outside the sector, and new guidance documents. Speeches, blog posts, academic commentary and settlements with no novel theory are "FYI", delivered in a monthly roundup or not at all. The tiers are written to the practice profile under the heading `## Materiality threshold`.